**`PreCompact` blocking of automatic compaction: two outcomes**

A Claude Code `PreCompact` hook can block automatic compaction (matcher `auto`) by exiting with code 2 or returning `"decision": "block"`, and the result depends on why compaction started. If it was triggered proactively, before the context limit, Claude Code skips it and the conversation continues uncompacted. If it was triggered to recover from a context-limit error the API had already returned, the underlying error surfaces and the current request fails.